Over a few months, a small-business owner named Rosa linked several services to her Claude account. Now she wants to tidy up: restrict what one can do, sign out of another, and get rid of a third. She has only ever seen the on/off toggles in the message box.

Those toggles control whether Claude can use a connector, the link to an outside service, in conversations. Fuller management happens on each connector's own page. Rosa goes to her connectors list at claude.ai/customize/connectors/yours and selects the one she wants to change.

Three jobs can be done from that page:

* **Tool permissions** sets how Claude may use the connector's tools, the actions it can take in the service
* **Disconnect** signs Claude out of the service
* **Remove**, in the three-dot menu, takes the connector off her account

On Team and Enterprise plans, removing a connector for the organization is an Owner's task.